**Worked example: what Claude can and can't see after a label is blocked**

Suppose an Enterprise organization has access to the public beta of sensitivity label blocking, which Anthropic announced for Claude on November 18, 2026. The feature stops Claude, on a best-effort basis, from reading the content of Microsoft 365 files and email that carry chosen Microsoft Purview sensitivity labels. The organization has a parent label, P, with one sublabel, S, and its Owner blocks P only.

*A spreadsheet labeled P, reached through the Microsoft 365 connector.* Excel is one of the file types the connector checks, along with Word, PowerPoint, PDF, and MP4, and it checks no others. Claude is expected not to read the spreadsheet's content. Its file name can still appear in file listings and search.

*A presentation labeled S.* This file isn't blocked by the choice of P. Blocking a parent label leaves its sublabels unblocked, so the Owner has to add S separately.

*An email labeled P.* The content is blocked, but listings and search can still show the subject, sender, and date.

*A Teams message, a calendar event, a transcript, or a SharePoint page.* The block doesn't cover any of these.

*A member who had Claude for Word open when the Owner saved the change.* Blocking in the add-ins for Word, Excel, PowerPoint, and Outlook starts only after people close and reopen them, so it hasn't started for this member yet.